**A colleague told me that once a Claude feature reaches stable status, it qualifies for zero data retention. Does that logic apply to Agent Skills?**

It doesn't. Status and retention eligibility are listed separately for Agent Skills, the modular packages of instructions, metadata and optional resources that extend Claude. The status of Agent Skills is stable. Their eligibility for zero data retention (ZDR) is "not eligible". Skill data is instead retained according to standard policy. Both statements are true at once: you are building on a stable feature, and the data belonging to your Skills falls under standard retention, with no ZDR coverage.